**Q: I'm new to equity research layouts. A colleague told me that Anthropic's initiating-coverage skill wants a chart every few hundred words and no half-empty pages. Did I hear that correctly?**

You did. In Anthropic's financial-services repository, Task 5 (Report Assembly) of the initiating-coverage skill asks for a text-dense report with charts every 200-300 words. It also puts a number on density: text and visuals should cover 60-80% of the page, and that applies on every page. "Dense" is one of the qualities the skill lists for the finished DOCX report, which is specified at 30-50 pages with 25-35 embedded charts.